**How ralph-loop drives each pass from its state file**

Feeding a prompt back on every loop, counting the passes and knowing when to stop all depend, in the ralph-loop plugin, on the file `.claude/ralph-loop.local.md`. The prompt comes from the markdown body. The iteration count and `max_iterations` are read from the frontmatter, `completion_promise` is extracted to decide termination, and the count is updated each time around. A missing file means no loop is active, so the work ends at once with a quick exit. The plugin-settings skill (plugin-dev toolkit, anthropics/claude-plugins-official) attributes all of these steps to the hook `stop-hook.sh`.